`betas` is an optional list of strings on the Anthropic Terraform provider's `anthropic_beta_external_storage` resource. Its values are sent in the `anthropic-beta` header in addition to `efs-2026-10-01`, which is always sent, and the provider's own `betas`. A change to this list alone updates the resource in place. If the API stops accepting one of the values, correct the list and run:

```
terraform apply -refresh=false
```